**When `execution_identity` is null**

`execution_identity` in a returned agent object of Claude Managed Agents on Amazon Bedrock (beta) holds the IAM role that the agent's sessions can take when a create-session request names no role. Its type allows null, but null occurs only for an agent that was stored with no role. No request can create such an agent: Amazon Bedrock refuses a create-agent request with a missing or empty role with a 400 error.